The error handler in a customer-support chatbot treats every 400 on a retry the same way: it drops the token that came with the refusal and tries again. Some of those second attempts fail too, and the developer can't tell which failures were about the token.

Fallback credit on Claude Platform (beta header `fallback-credit-2026-07-01`), which credits a retry for the first model's cache reads, makes the two kinds easy to separate. Every token error message starts with `fallback_credit_token:`. Nearly all are 400 `invalid_request_error` responses. An exception is `fallback_credit_token: redemption temporarily unavailable`, which is a 529 `overloaded_error`.

A 400 without the prefix comes from the validation of the fallback model, meaning the model that received the retry. The handler should check for the prefix first and treat unprefixed 400s as problems with the request to that model.